After an acquisition, engineering manager Adaeze inherited six repositories she has never read, some on GitHub and some on another Git provider. She wants a thorough first picture of their security problems before her team starts shipping changes.

The Deep Scan in Claude Security provides that starting point. Claude Security is in beta for users on Claude Enterprise plans. Adaeze creates a project and connects her repositories to it. A project can connect up to eight repositories, from GitHub or from other Git providers, so all six fit in one. Claude then reads the code, writes a threat model, and runs a deep baseline scan. The threat model is the project's record of context, which Claude uses when deciding what to flag and how to rate it.